# Support thread: why Claude Sonnet 4.6 needs a different computer use version

**Developer:** I want Claude to control a desktop. A tutorial told me to add this entry, but my service runs on Claude Sonnet 4.6. Is it the right one?

```json
{"type": "computer_toolset_20260801"}
```

**Support engineer:** That entry declares the computer use toolset, and on a model that accepts it, the one line gives Claude 17 member tools such as `zoom`, `type`, `left_click` and `screenshot`. Claude Sonnet 4.6 is an exception. It supports computer use only through the `computer_20251124` tool version, and that version requires a beta header. Claude Opus 4.7, Claude Opus 4.6 and Claude Opus 4.5 are in the same position.

**Developer:** Which beta headers exist?

**Support engineer:** Two are listed for the computer use tool: `computer-use-2025-11-24` and `computer-use-2025-01-24`.

**Developer:** Are other Claude 4 generation models supported?

**Support engineer:** The supported IDs from that generation are `claude-opus-4-8`, `claude-opus-4-7`, `claude-opus-4-6`, `claude-opus-4-5-20251101`, `claude-sonnet-4-6` and `claude-haiku-4-5-20251001`. Being on the list doesn't mean that every tool version works; check the version for the model you choose.

**Developer:** If I build on `computer_20251124` now, can I just swap the model ID later?

**Support engineer:** Not always. Some models accept only `computer_toolset_20260801` and answer earlier versions with a 400 error. Claude Opus 5.5 on the Claude API is one of them. An integration built on `computer_20251124` or `computer_20250124` can be migrated to the toolset, so plan that work together with the model change.